**Q: Who can shut down an MCP working group on purpose?**

Retiring a working group in the Model Context Protocol (MCP) project by proposal takes two actions. The group's Lead or a Core Maintainer proposes retirement and gives a rationale. A Core Maintainer or a Lead Maintainer then approves the proposal. A Lead can therefore start the process, but the proposal takes effect only with that maintainer approval. This is not the only route to retirement: a working group is also retired when it has finished all planned deliverables or has had no active work for a sustained period. After retirement, the group's documentation is archived and its channels are marked inactive.